# Anatomy of one consultation between an executor and an advisor

Two models take part when a Messages API request includes the advisor tool, a beta feature enabled with the header `advisor-tool-2026-03-01`. The executor is the request's top-level `model` and does the task. The advisor is a higher-intelligence model that the executor can consult while it generates.

The developer's share of the setup is an entry in `tools` with three mandatory strings. Two are fixed: `type` is `"advisor_20260301"` and `name` is `"advisor"`. The third, `model`, is the advisor's model ID. It can't be chosen freely, because it has to form a valid pair with the executor, and it sets the price, because every advisor call is charged at that model's rates. The options `max_uses`, `max_tokens` and `caching` may be left out.

```json
{"type": "advisor_20260301", "name": "advisor", "model": "claude-opus-4-8"}
```

With `claude-sonnet-5` as the executor, a consultation that succeeds leaves two blocks in the assistant's content, in this order:

```json
[
  {"type": "server_tool_use", "id": "srvtoolu_abc123", "name": "advisor", "input": {}},
  {
    "type": "advisor_tool_result",
    "tool_use_id": "srvtoolu_abc123",
    "content": {"type": "advisor_result", "text": "Use a channel-based coordination pattern..."}
  }
]
```

The first block records that the executor asked for advice. The second holds the advice in `content` and points back to the first through `tool_use_id`, which repeats the `id`.

The `input` object is empty in every advisor call. The executor therefore has no way to hand over a question or a note through that field; it only signals the timing. What the advisor reads is assembled by the server from the transcript. The `text` field in this example is readable because Claude Opus 4.8 is one of the advisor models that answer in plaintext.